**`BetaCacheMissMessagesChanged` (beta Messages API)**

`BetaCacheMissMessagesChanged` is a value of `diagnostics.cache_miss_reason` in responses from Claude's beta Messages API (`POST /v1/messages`). That field explains why the prompt cache could not fully reuse the previous request's prefix. This particular reason describes a request whose `model`, `system`, and `tools` match the previous request's, but whose `messages` differ in an earlier entry instead of only having new entries appended.